Code with Claude's 2026 agenda, as Anthropic described it on March 18, 2026, included an expanded lineup of technical sessions and talks. The speakers at the developer conference were to be Anthropic engineers as well as developers at startups and enterprises shipping with Claude. Anthropic said a preview of the full agenda would be available in early April.